**Input tokens climb faster per turn in long Claude Haiku 5.5 conversations**

*I've allowed for the new tokenizer already. By turn twenty the input still looks heavier than it did on Haiku 4.5. What else is in there?*

Check for earlier thinking. Claude Haiku 5.5 keeps thinking blocks from previous turns in context, and those blocks add input tokens. Claude Haiku 4.5 behaves differently: it keeps the thinking blocks of the latest turn only. Since adaptive thinking is on by default on Claude Haiku 5.5, this can happen in conversations whose requests never set `thinking`. The feature for removing older blocks is thinking block clearing. Use it when you want that older reasoning out of the context.